`helm` finished without complaint last time, so a developer at a solar-panel installer assumes the chart was authentic. The chart runs the link between claude.ai and the company's site-survey MCP server, and an upgrade is due this week.

A clean run proves nothing about signatures. For an MCP tunnel in Claude Enterprise, Anthropic's release workflow signs three artifacts: the Helm chart, the `tunnel-gateway` image (the proxy), and the `tunnel-client` image. Helm, Argo CD, and Docker don't check these signatures.

The developer has to check them himself, with cosign 3 or later, before each install or upgrade. That includes this week's upgrade, even though the tunnel is already running. He takes the chart version and the three digests from the MCP tunnel releases page, checks the signature and provenance of each artifact, and deploys by those digests only if all three pass.